A reference librarian is assembling a reading list on how AI tools handle very long documents. A patron has asked why such a tool might read hundreds of pages well and still decline to answer from one stray line.

Anthropic's article "Long context prompting for Claude 2.1," published on December 6, 2023, addresses that question. It reported three findings. Claude 2.1 recalled information very well across its 200,000-token context window, the amount of text it could take in at once. The model could nonetheless be reluctant to answer questions based on an individual sentence in a document, especially a sentence that had been injected or was out of place. A minor edit to the prompt removed this reluctance and, according to Anthropic, produced excellent performance on these tasks.